A deployment's GitHub repository token and the secrets of a vault credential reach the API during Terraform's work, yet neither is written to Terraform state or to a plan. Other Managed Agents values, such as agent system prompts, do get recorded. The beta Anthropic Terraform provider achieves the difference by accepting those two kinds of secret through write-only arguments.